`anthropic_service_account` is a data source in the Anthropic Terraform provider, the provider that manages an Anthropic organization and Claude Managed Agents resources as code. It represents a service account, which the provider's documentation describes as a "Named non-human identity within the caller's organization." The identity therefore has a name, is not a person, and belongs to the organization of whoever is making the call. The provider is in public beta, and breaking changes may require updates to a configuration.